One or two projects is the number Anthropic suggests for an organization's first AI pilots. Each is meant to prove the value of AI while also developing the organization's capability, and spreading the pilots over different business functions shows how versatile AI is. The recommendation comes from the pilot chapter of Anthropic's Enterprise AI Transformation Guide.